**A lookup table that gave the wrong answer**

To save time, a development agency wrote an internal cheat sheet: summarizers and help bots are restricted, assistants are open-ended. Then two client projects, both called "summarizer," turned out to behave differently.

The shortcut fails because Claude Platform classifies an offering as promptable or non-promptable by what its end customers can do. Support assistants, domain or company-data assistants, meeting recaps, shopping assistants, and document or podcast summarizers can each land in either class, and small product decisions can change the answer. A summarizer that only summarizes what a customer links to is non-promptable, while one where Claude follows instructions that a customer placed in the file is promptable.

Claude Platform's examples are typical versions of each product. The agency should replace its table with a per-project review of what end customers can ask for and what they get back.